**Q: Can I name a custom tool `orders.lookup` in `anthropic_beta_agent`? I like dotted names.**

That name won't fit the rules, because a period is not one of the permitted characters. In the Anthropic Terraform provider's `anthropic_beta_agent` resource, `tools.custom.name` is a String made of letters, digits, underscores and hyphens. It has to be between 1 and 128 characters long, and it must be unique.

Swap the dot for an underscore or a hyphen and the name works: `orders_lookup` and `orders-lookup` both qualify, and so does `orders_lookup_2`, since digits are allowed. A name containing a space, like `orders lookup`, falls outside the allowed characters just as the dotted form does.

```terraform
tools = [{ custom = { name = "orders_lookup" } }]
```